`marketplace_id` is an optional body parameter of Create Plugin (`POST /v1/organizations/plugins`) in the Claude Plugins API, available to Claude Enterprise organizations. It identifies the organization-owned plugin marketplace that will hold the new Plugin, and its value starts with `marketplace_`. The marketplace must be of the `manual` kind, meaning its Plugins are uploaded and not synchronized from a repository. Without the parameter, the Plugin is created in the organization's library marketplace, an organization-owned `manual` marketplace that is created on first use.